The error text `was sent after the call ended` describes a specific sequence in a Claude Messages API request with async tools: a call got a running result (`status: "running"`), then a final result, and then one more. That last `tool_result` causes the 400 and has to be dropped. Its output never reaches Claude. If Claude still needs the information, deliver it as the result of a later tool call, for example a call to a tool that reports the status of the work.